"Host it yourself and both limits go away," a volunteer tells the developer of a chess-club pairing assistant, after skimming a comparison of deployment options. The developer wants to check the claim before repeating it in the project's README.

The claim is too broad. Claude Managed Agents, in beta, has two data handling statuses, and only one has an exception.

Zero data retention (ZDR): Managed Agents is not eligible, except for self-hosted Managed Agents under Legacy ZDR. Both parts of that condition matter, so self-hosting alone is not the exception.

HIPAA: Managed Agents is not eligible, and no self-hosted exception is listed. The status applies to all Managed Agents sub-features, among them webhooks, which notify an endpoint of major state changes.

An accurate README line would read: "Not eligible for ZDR (exception: self-hosted under Legacy ZDR); not eligible for HIPAA across all sub-features."